Status `403` on a Claude API user profile update that marks a customer as eligible for zero data retention (ZDR), with the `platform-efs-attestation-2026-11-05` beta, has two meanings. Either the credential lacks the developer role or higher, or your organization can't mark customers. In the second case, check that you accepted the Platform Zero Data Retention terms and that the credential belongs to the organization serving those customers. Status `503` means that Anthropic couldn't check your access, so try again.